Anthropic's `dpa-review` skill, found in the privacy-legal plugin of the claude-for-legal repository, lists an aggressive breach notification window among the risks in a customer's Data Processing Agreement (DPA) when the user's company is the processor. The skill warns that such a window "often demands notice before we know what happened." Claude is told to research the regulatory floor for each applicable regime, cite primary sources for it, and then compare that floor to the position in the team's DPA playbook.